**Once I connect General Translation to Claude, Claude can get into every project on the platform and publish things without checking with me, can't it?**

No, on both points. Setting up the General Translation connector starts with you signing in with your own General Translation account and approving the access Claude gets. From then on, Claude can only reach the organizations and projects that your account can reach, so anything closed to you is closed to Claude as well. Publishing isn't silent either: the connector's tools that publish content or change files ask for confirmation before they run.